# Upgrade briefing: what a Go project gains between SDK 1.42.0 and 1.63.0

A team whose Go service is pinned to version 1.42.0 of the Anthropic Go SDK (anthropic-sdk-go) is planning a move to 1.63.0. This briefing groups selected additions from that span by the part of the service they touch.

**Observability.** Two betas land almost immediately. Cache diagnostics was added as a beta in 1.43.0 (2026-05-13), and 1.45.0 (2026-05-21) added the thinking-token-count beta, which reports estimated tokens in thinking block deltas when a response is streamed. Stream handlers should also be reviewed for `system.message` events, which the client began supporting in 1.52.0 (2026-06-24).

**Tools.** June delivered two dated tool versions: `code_execution_20260120` in 1.51.0 (2026-06-18) and the 20260318 web fetch tool in 1.53.0 (2026-06-29).

**Response handling.** Any code that lists the possible stop reasons, the values that say why a response ended, needs one more entry. Version 1.60.0 introduced `model_context_window_exceeded` on 2026-07-23.

**Sessions and skills.** Version 1.62.0 (2026-08-06) added support for four features: session budgets, the advisor tool, pinned inference location and skills auto-loading from GitHub. It also added a beta, `mid-conversation-tool-changes-2026-07-01`.

**Dreaming.** The SDK first supported dreaming in 1.57.0 (2026-07-10). The target release, 1.63.0 (2026-08-10), added `output_behavior` to dream creation, so the caller can either have a new memory store created or have the input store updated in place.

**Where to stop.** If the service does not need `output_behavior`, 1.62.0 covers every other item above. If it also has no use for the 1.62.0 features, 1.60.0 covers the remaining items.